**SDK beta and stable milestones in SEP-3398**

The SDK beta and stable milestones in SEP-3398, the Model Context Protocol (MCP) Release Cycle Updates proposal accepted on 2026-10-14, make release expectations explicit: Tier 1 SDKs publish betas 1.5 months before release and stable support before specification publication. Tier assignment procedures under the SDK tiering policy are preserved. Experimental features and extensions remain excluded from mandatory tier coverage.